**Our company handles regulated data. I assumed the Compliance API was a nice-to-have and that I'd copy our general data policy into Claude Enterprise's retention setting. Sound right?**

Both assumptions change with regulated data. The Compliance API, Claude's record of conversation content and activity events, goes from optional to expected. The retention window is typically chosen against your regulatory and contractual obligations instead of the general data policy, and your risk owner makes that call. Since retention is organization-wide, every team receives the regulated group's number. Keep two limits in mind: for Claude chat the Compliance API is generally available on Enterprise plans excluding Public Sector organizations, and your legal and compliance owners decide whether it meets a given requirement.